**When a Claude Console destination is required for tracing**

Whether a developer must configure anything in the Claude Console to get OpenTelemetry traces depends on which part of the Claude Platform the agent uses. A Console destination is required for two of them, namely the Messages API and Claude Managed Agents. The third, the Anthropic SDKs, exports its traces automatically. These requirements come from Anthropic's public beta announcement of October 14, 2026.